A skill's `description`, according to the skill authoring reference in Anthropic's Small Business plugin, is the only thing that decides whether the skill fires, so it matters more than anything in the body. It needs two halves: what the skill does, concrete and in third person, and when to trigger, in the owner's actual phrases. The reference contrasts two versions:

```
Bad:  Reconciles commission data.

Good: Matches the monthly carrier commission file against what's booked in
      the CRM, flags anything off by more than USD 5, and drafts a chase email
      per carrier. Use whenever the owner mentions commissions, the carrier
      file, reconciling what they're owed, or says the monthly statement
      came in.
```

Generic phrasing leaves the skill unused.